Ren, a test engineer on Linux, asks Claude Code to run browser tests with Chromium and to start containers with rootless podman. The commands run inside Claude Code's sandbox, and Ren needs them to be able to create user namespaces there.

Claude Code 2.1.305 added a setting for this case, `sandbox.allowNestedUserNamespaces`. It exists so that sandboxed commands on Linux can create user namespaces, and the changelog names Chromium and rootless podman as the examples.

The setting carries a warning that Ren has to weigh before turning it on. In the changelog's words, "this lets them get around the sandbox's file protections." Allowing nested user namespaces therefore gives sandboxed commands a way past the limits that the sandbox places on files.